The owner of a three-person wedding photography studio keeps client inquiries and bookings in Pipedrive. She has no developer on staff and worries that getting an AI assistant to read her records would mean hiring someone to write code. She also wonders whether her subscription level is high enough.

The official Pipedrive connector for Claude addresses both worries. Its listing in the Claude marketplace states "No coding or custom integrations required" and "Available on all paid Pipedrive plans." The condition that matters for her is that her Pipedrive plan is a paid one; the listing names no particular tier beyond that. If it is, she can add the connector from its marketplace page with "Add to Claude" and start working with her Pipedrive records in plain language, with nothing to build or program herself.